Theatergoers read every word that a box-office chatbot, built on Claude, sends about seat swaps and sold-out shows. The marketing director has said the wording of those replies is hers to decide. A developer still wants automated rounds of improvement against the bot's eval.

An eval hill-climbing loop normally applies each round's change and leaves review for afterward. That default is not the recommended setup here. When the edited material is customer-facing copy, legal, medical or regulated content, or anything the owner said a human must own, the recommendation is to show each round's diff for a yes/no before it runs. The box-office replies qualify twice, as customer-facing copy and as text a person has claimed. The developer picks this mode when approving the plan, and the choice is stored as `approve_each_round` in `_state.json`.